A developer is building a plant-care app in which Claude calls a `schedule_watering` function. Most calls work, but now and then an argument arrives in a shape the function can't handle, so she has wrapped every handler in code that checks and converts types by hand.

Strict tool use on the Claude API fits this problem. A tool definition is the description of a function that Claude may call, and it includes a JSON Schema for the function's arguments. Adding `strict: true` to that definition makes Claude's tool inputs follow the schema, so her watering function receives arguments of the types it declared. The guarantee applies when the response's stop reason is `tool_use`, so her code should check the stop reason before it runs the call.